**Parser bug? Some items on my Managed Agents stream have no `processed_at`.**

Look at whether they are `event_start` or `event_delta`. In Claude Managed Agents those two are preview events that exist only on the stream, and they carry only the `id` of the event they preview. A missing `processed_at` on them is expected.

Persisted events are different. All of them carry three fields: `id`, `type` and `processed_at`. The last is an ISO 8601 timestamp that is set when the event finishes processing. On events you send, it can be `null` while the event is still queued behind earlier ones. Handle previews as a separate case in your parser.